The log entry `request completed`, written by the proxy of an MCP tunnel in Claude Enterprise, can carry status 421, 301, 302, 307, or 308. That status came from your MCP server, since the proxy hands the server's response back without changing it. The correction depends on the number. For 421, change the server's settings so that it accepts the route's internal host and port. For any of the four redirect codes, change the connector URL, the address that was entered when the connector was added in claude.ai.